**Q: Which command-line flag makes the Zoom Video SDK Linux bot join as host instead of participant?**

There is no flag for it. In the partner-built Zoom plugin's Video SDK Linux session-join example (Anthropic's knowledge-work-plugins repository), the bot's role is set by the JWT token it is given. The token's `role_type` field decides it: `role_type=1` means host and `role_type=0` means participant. To test both roles, generate one token of each kind and pass the matching one to `ZoomVideoSDKBot`:

```bash
# Test as host (role_type=1 in JWT)
./ZoomVideoSDKBot "host-session" "Host Bot" "$HOST_JWT_TOKEN"

# Test as participant (role_type=0 in JWT)
./ZoomVideoSDKBot "join-session" "Participant Bot" "$PARTICIPANT_JWT_TOKEN"
```

The example's Python and Node.js token generators both default to role 1, the host.